An IT help desk technician at a company on an Enterprise plan gets a ticket from an account manager. She has opened Claude in her browser, wants to use the saved workflows and connected tools that she set up, and cannot find them there.

The explanation is the side panel. In Claude in Chrome, the browser extension for paid plan users on Chrome, features depend on which side panel a person has. A user's skills, plugins and connectors work in the Cowork side panel. On Enterprise plans, users have the classic side panel until an owner enables the Cowork side panel for them.

The technician's next step is to ask an owner to enable the Cowork side panel for the account manager. Until then, she can save repeatable workflows in the classic side panel as shortcuts.